**Q: Do the Claude API, Claude Console and claude.ai each need their own egress rule, or is it one set of addresses? We have an Enterprise plan, if that matters.**

One set of Anthropic inbound addresses serves all three, including Team and Enterprise plans. If your network restricts outgoing traffic, allow connections to:

```text
160.79.104.0/23
153.61.224.0/22
2607:6bc0::/48
```

The first two are IPv4 and the last is IPv6. Claude Console and claude.ai also load resources from other hosts outside these ranges. Sign-in, for example, loads an hCaptcha browser check, so allow `hcaptcha.com` and `*.hcaptcha.com` too. API requests on Claude Platform on AWS or Claude Models on Google Cloud (Anthropic managed) go to the cloud provider's endpoint, so these addresses don't apply to them.